**Q: Key expiration versus IP allowlisting for Claude API keys: do I pick one, or do they do different jobs?**

They limit different things after a leak. An expiration caps how long a leaked Developer API key stays usable. You choose it when you create the key in the Claude Console, and it can't be changed afterward. IP allowlisting, which is in beta, restricts where a leaked key works.

One covers time and the other covers place, and neither replaces routine care. Store the key in a secrets manager and rotate it on a schedule. If you think a key has leaked, disable or delete it on the Console's API keys page instead of waiting for it to expire.